**My company pushes a plugin through managed settings, and I installed my preferred version of it, with the same name, from another marketplace. I can just disable theirs so my hooks run, right?**

You can't. In Claude Code, only one plugin per manifest name gets its hooks, and a copy that your organization's managed settings turn on is the one that holds the name. The usual fix, disabling the holder and running `/reload-plugins`, isn't open to you here, because a copy turned on by managed settings can't be disabled by you. For as long as both copies are installed, the hooks of your copy stay off, even though `/plugin` lists it as enabled.